A support-tools team serves its skills from a Model Context Protocol (MCP) server, and Hannah reviews them by hand after every merge, reading the output and hoping to spot anything broken. She wants a command that does the checking.

The MCP Inspector CLI has two skill methods, and both accept `--verify`, which checks the skills returned. `skills/list` needs no companion flags. `skills/get` fetches by address and requires `--uri`.

```bash
mcp-inspector --cli node build/index.js --method skills/list --verify
mcp-inspector --cli node build/index.js --method skills/get --uri <uri> --verify
```

Hannah puts the first line in the CI pipeline to check what the server lists, and runs the second when she is working on a particular skill. Each run connects, sends that one request, prints the result and exits.